**How do I change Claude Code's tone without changing how it codes?**

*I'm writing a custom style purely about how answers are presented. I want the engineering behavior left alone. Anything I need to set?*

Yes. Add this line to the frontmatter of your custom output style, the metadata block at the top of its Markdown file:

```yaml
keep-coding-instructions: true
```

The setting keeps Claude Code's software engineering instructions alongside your own. It's meant for exactly your case, where you're adjusting how Claude communicates but want it to code the same way. Leave the field out when Claude won't be doing software engineering, for example in a style that turns it into a writing assistant or a data analyst.